The final-message helper in each Claude API SDK builds the complete message from a streamed response. For responses with thinking, it is the recommended way to assemble the result, because each thinking block then keeps its signature. The signature is the encrypted full thinking, which the API uses on later requests to verify the block and restore Claude's reasoning.